At a bike repair shop, a blocking Java program prints Claude's tune-up instructions for the mechanic. The developer narrowed the stream down to text pieces first and tried to save the complete reply at the end of that pipeline, where only text is left.

The Anthropic Java SDK's `MessageAccumulator` takes whole `RawMessageStreamEvent` objects, so it belongs at the front. On a synchronous stream, a `Stream.peek()` call placed ahead of the `flatMap` steps records each event, and the later steps extract the text for printing:

```java
MessageAccumulator messageAccumulator = MessageAccumulator.create();

try (StreamResponse<RawMessageStreamEvent> streamResponse =
         client.messages().createStreaming(createParams)) {
    streamResponse.stream()
        .peek(messageAccumulator::accumulate)
        .flatMap(event -> event.contentBlockDelta().stream())
        .flatMap(deltaEvent -> deltaEvent.delta().text().stream())
        .forEach(textDelta -> IO.print(textDelta.text()));
}

Message message = messageAccumulator.message();
```

After the `try` block ends, `message` holds a `Message` similar to a non-streaming reply. `createParams` is the request's `MessageCreateParams`.